A hospital kitchen's purchasing officer has received a supplier's new price list as a PDF. His ordering spreadsheet is open, and he needs to compare the two, then mention the price changes in a memo and a few slides, without copying figures between windows by hand.

Claude for Microsoft 365, Anthropic's product that puts Claude inside Excel, PowerPoint, Word, and Outlook, lets a user bring any document into the conversation. He drops the PDF into the sidebar, the panel where he talks to Claude, in Excel. A doc works too, and so does the sidebar of any of the apps. Claude reads the dropped file alongside the open file, here the ordering spreadsheet. It also references the file in the other apps, so the price list is available when he moves to Word for the memo and PowerPoint for the slides.